**Decision guide: does the Sent plugin cover this messaging job?**

This guide matches common messaging jobs against what the Claude marketplace listing for the Sent plugin (claude.com/marketplace/plugins/sent) says the plugin does. Each answer reflects the listing's own claims.

*Are you moving from another messaging provider?* Migration from other messaging providers to Sent is one of the tasks that the listing names.

*Which channels do your messages use?* Three are named: SMS (Short Message Service, or text messages), WhatsApp, and RCS (Rich Communication Services). The plugin is for sending and managing messages on these channels with Sent.

*Do you need WhatsApp templates or an RCS agent?* Both jobs appear in the listing, which says that the plugin can author WhatsApp templates and launch RCS agents.

*Is there a brand or campaign to register in the US?* For A2P 10DLC, short for application-to-person messaging over 10-digit long code numbers, the listing offers registration of both brands and campaigns. It describes this registration as a US one.

*Does your application need webhooks?* A webhook is an HTTP callback that notifies a system of an event, and building webhooks is among the listed uses of Sent.

*Do you want to know how well messages are getting through?* That question concerns deliverability, which the listing says the Sent plugin can be used to analyze.